**`TelemetryDestinationStateParams` (Claude API)**

`TelemetryDestinationStateParams` is the state that a caller sets on a telemetry destination, an OpenTelemetry destination registered with the Claude API. It has an enabled form and a disabled form:

```
TelemetryDestinationStateParams = TelemetryDestinationStateEnabledParams or TelemetryDestinationStateDisabledParams
```

The state is set by `type` alone. A caller can't set the `reason` of a disabled state, because only the API sets that value.